Rather than wait for CI, a contractor named Oren wants to find out on his own machine whether his branch of the Anthropic Terraform provider breaks existing configurations.

He can run tfcompat, the breaking-change check, from the root of the anthropics/terraform-provider-anthropic repository, provided he has Go and Terraform 1.15 or later:

```sh
git worktree add ../base origin/main # or the branch your change targets
go run -C tools/tfcompat ./cmd/tfcompat -seeds "$PWD/tools/tfcompat/seeds.json" "$PWD/../base" "$PWD"
```

The first command checks out the base into `../base`, because tfcompat builds the provider from both the base and the head and compares them. If Oren's change targets another branch, he puts that branch in place of `origin/main`. The second command passes the seeds file through `-seeds`, followed by the base worktree and then his current directory.